A solar-panel installer's scheduling product has one agent meant to read calendars and another meant to rewrite them. The developer's homemade rule flags every calendar edit, which buries him in alerts about the agent that was built to make edits. He needs a review that knows what each agent was set up to do.

Risk detection in self-hosted Claude Managed Agents works with that context. For each new or changed session, the server sends Claude the session along with the agent's setup. Claude compares what the agent did in the transcript with that configuration, such as its instructions, allowed tools, and MCP servers, then sends findings back to the server, which gives the team the results. He turns on risk detection and chooses both agents. Since Claude can miss risky behavior or flag a session by mistake, he reads the evidence in each finding.